**The Errors tab in `/plugin` says `commands path not found`. What's broken?**

A component path in your Claude Code plugin's manifest, the `.claude-plugin/plugin.json` file, points at nothing. The general form of the message is `<component> path not found: <path>`, and in your case the component is `commands`. The same error can appear for other manifest paths, such as `skills`, `agents`, or `hooks`.

There are two fixes, depending on which side is wrong. If the manifest has the wrong path, correct it. If the path is right but the directory is missing, create the directory. Then run `/reload-plugins` in the session so that Claude Code applies the change.